**Renewing credentials on purpose, mid-session**

Samir, a site reliability engineer, is about to begin a long debugging task in an open Claude Code session. He knows his AWS sign-on is close to expiring. His habit has been to quit, log in from the shell, and launch again.

On Claude Platform on AWS, the Anthropic-operated Claude API with AWS authentication, Claude Code can refresh credentials without a restart. The condition is that `awsAuthRefresh`, the setting that holds a login command, is configured in a settings file such as `~/.claude/settings.json`:

```json
{
  "awsAuthRefresh": "aws sso login --profile my-profile"
}
```

With that in place, Samir runs `/login`, selects **3rd-party platform**, and then selects **Claude Platform on AWS · refresh credentials** under **Using 3rd-party platforms**. Claude Code runs the configured command and re-reads his AWS credentials while the session stays open.